**Code review: a writing app's requests to the Claude API**

The pull request updates a writing app that calls `/v1/messages`. Its description makes two claims: linked customers will now pay for their own usage, and all generated text carries Anthropic's text watermark. These are the request settings under review, where `top_k` is a non-default value that the author chose:

```json
{
  "model": "claude-opus-4-5",
  "top_k": 5
}
```

**Comment 1: the watermark claim is too strong.** Text from Claude Opus 4.5 carries the watermark on supported platforms, as does text from Claude Opus 4.6, Claude Sonnet 4.5, and Claude Haiku 4.5. A request to any of these four models that gives `temperature`, `top_p`, or `top_k` a non-default value might produce text without it. Either remove `top_k` or reword the claim. Claude Opus 4.5 is also deprecated, with retirement on the Claude API scheduled for January 22, 2027, and Claude Opus 5.5 is the recommended migration.

**Comment 2: nothing here chooses the payer.** Linked billing lets an app's customers pay for Claude usage through their own Claude organization. It is in beta and uses the `user-profiles-billing-2026-10-01` beta header. After a customer links their organization, the app sets `billing_policy` on each request to decide who pays. These settings omit it, so please add it where every request is built. The same per-request field applies to `/v1/chat/completions`.

**Comment 3: the sign-up screen offers linking to everyone.** Linked billing works for customers whose organization pays Anthropic directly for API usage. The screen should state that condition.

**Comment 4: the code treats a link as permanent and unlimited.** A customer can open the Claude Console and set a spend cap for this app or unlink it. The app's billing logic needs to allow for both.